An operations engineer needs extra configuration for one particular agent run. His workaround is a script that edits the project's `.claude/settings.json`, launches the agent, and then restores the file.

The Claude Agent SDK's `settings` option makes the edit unnecessary, because it adds settings for a single session. In both Python and TypeScript the value can be a path to a settings file or an inline JSON string. TypeScript accepts a third form, a settings object.

```python
options = ClaudeAgentOptions(
    settings="/path/to/session-settings.json",
)
```

He passes these options to `query()` for the run that needs them. The supplied values combine with the regular settings files according to a precedence order. This option is separate from `settingSources` (TypeScript) or `setting_sources` (Python), which chooses among the user, project and local sources.